Setting up Drizzle ORM for the managed Postgres database Netlify DB, writing edge function middleware on the Deno runtime, controlling the CDN cache, building image transformation URLs, editing `netlify.toml` and working through a deployment workflow are all hands-on Netlify tasks. Each is among the practical details that the listing for one Claude Code plugin says its skills address. That plugin is Netlify Skills, found on the Claude plugin marketplace.